Which credential should a self-hosted worker present when its Claude Managed Agents environment belongs to Claude Platform on AWS? It has two valid choices. The worker can authenticate through AWS IAM (SigV4), or it can use an API key that was generated in the AWS Console. An environment key from the Claude Console is the wrong credential, because the Claude Platform on AWS endpoint doesn't work with it. Worker authentication on self-hosted environments is the name of this difference from first-party Claude Managed Agents.